Who entered a Zoom meeting, and at what time, shows up in a `participant` object nested within `payload.object`, going by the sample in the Zoom plugin's WebSockets event reference. The sample gives the person's `id`, `user_id`, `user_name` and `email`, plus a `join_time`. The Zoom WebSocket event that fires when a participant joins is `meeting.participant_joined`, and its nested object is:

```json
"participant": {
  "id": "participant123",
  "user_id": "user456",
  "user_name": "John Doe",
  "email": "john@example.com",
  "join_time": "2024-01-25T10:02:00Z"
}
```